**Which Notion connector tools handle writing pages and comments in Claude?**

For creating and changing pages, the Notion connector in the Claude marketplace lists tools including `notion-create-pages`, `notion-update-page` and `notion-duplicate-page`. The first of these is spelled with the plural "pages," while the update and duplicate tools use the singular "page." Comments have two tools of their own: `notion-create-comment` and `notion-get-comments`. Here the create tool is singular and the get tool is plural. All five belong to the connector's list of 24 tools, each of which carries the `notion-` prefix.